Read, send, wait: an edit to an organization's Claude IP allowlist follows that order, because a write needs both the full set of ranges and the version of the list that it builds on. The reading step supplies the ranges and the version. The sending step submits the entire desired list with that version. The waiting step is spent checking applications for 403 responses while the change takes effect. In the Admin API (beta), the first two steps are `GET` and then `POST` on `/v1/organizations/ip_allowlist`. Swapping out a range that still carries traffic calls for a different procedure, the one for moving traffic to a new range.